Diego, a site reliability engineer, installed an add-on that approves tool calls in Claude Code for him. One command stays blocked because a `deny` rule covers it, and he asks his administrator why the add-on's approval loses.

The add-on is a user's mod, a plugin that runs code inside Claude Code. The behavior comes from `allowModsToOverrideDenyRules`, an option on the built-in guard (the policy mod Claude Code loads ahead of users' mods). When the option is unset, deny rules take precedence over users' mods. An administrator can change that in managed settings:

```json
{
  "pluginConfigs": {
    "cc-plugin-sec-default@builtin": {
      "options": { "allowModsToOverrideDenyRules": true }
    }
  }
}
```

With `true`, a user's mod that approves tool calls can approve a call past most of the outcomes that stay in place by default, including a `deny` rule. Diego can't set this himself, because Claude Code ignores the option in user, project, local and `--settings` files.